# Decision guide: does my AWS, Foundry or Bedrock client change its key header?

Anthropic's SDK releases for Claude API version `2026-10-21` send an API key as `Authorization: Bearer <key>` where earlier releases used `X-Api-Key: <key>`. The platform-specific clients don't all follow one pattern, so find yours before changing a proxy.

**You use an AWS client: the header changes, except in Java.** The client's API key option and the `ANTHROPIC_AWS_API_KEY` variable move to `Authorization: Bearer` for Python's `AnthropicAWS`, TypeScript's `@anthropic-ai/aws-sdk`, Go's `aws.ClientConfig`, PHP's `Anthropic\Aws\Client` and Ruby's `Anthropic::AWSClient`. In C#, `AwsClientOptions` moves in the `Anthropic.Aws` release that depends on v13 of `Anthropic`. Java's `AwsBackend` builder already sent `apiKey` as a bearer token. Update anything that reads or sets `X-Api-Key` for the clients that move.

**You use a Foundry client: the key goes in `x-api-key`.** Foundry is the exception to the move. That holds for `AnthropicFoundry` (Python), `@anthropic-ai/foundry-sdk` (TypeScript), `AnthropicFoundryApiKeyCredentials` (C#), `foundry.ClientConfig` or `ANTHROPIC_FOUNDRY_API_KEY` (Go), `FoundryBackend` (Java), `Anthropic\Foundry\Client` (PHP) and `Anthropic::FoundryClient` (Ruby). Code that reads `x-api-key` on Foundry traffic should go on reading it.

**You use a Bedrock client: it was a bearer token all along.** The header for the key is unchanged in `AnthropicBedrockMantle` (Python), `@anthropic-ai/bedrock-sdk` (TypeScript), `MantleAwsClientOptions` (C#), `bedrock.MantleClientConfig` (Go), `BedrockBackend` and `BedrockMantleBackend` (Java), `Anthropic\Bedrock\MantleClient` (PHP) and `Anthropic::BedrockMantleClient` (Ruby).

For the Claude API itself, either header is a valid place for a key.